# Code review: a newsletter listener for the Claude Agent SDK email-agent demo

This TypeScript listener, an event-driven script for the email-agent demo in anthropics/claude-agent-sdk-demos, was submitted as `listener1.ts`:

```typescript
export const config: ListenerConfig = {
  id: "l1",
  name: "l1",
  enabled: true,
  event: "email_received"
};

export async function handler(email: Email, context: ListenerContext): Promise<void> {
  await context.notify("New email", { priority: "high" });
  if (email.body.includes("news")) {
    await context.archiveEmail(email.messageId);
  }
}
```

**Naming.** The demo recommends a descriptive, unique `id`, a human-readable `name` because the UI displays it, and a kebab-case file name that states the purpose. Rename the file `auto-archive-newsletters.ts`, the ID `auto_archive_newsletters` and the name "Auto-Archive Newsletters".

**Filtering.** Matching "news" anywhere in the body will catch unrelated mail. Use a precise filter to avoid false positives, and place it first with an early return so that other emails cost no extra work. Handler logic should finish in under 1 second, and the filter needs thorough testing.

**Side effects.** Archiving and starring are permanent, so a loose filter does lasting damage here.

**Notifications.** A `high` alert for every message is excessive. Notify only when something is truly important, pick a priority that fits, and provide relevant quick actions with a notification.

**Errors.** The `archiveEmail` call is unguarded. Handlers should catch failures from context methods themselves, log them and tell the user.

Suggested handler:

```typescript
export async function handler(email: Email, context: ListenerContext): Promise<void> {
  if (!email.from.includes("newsletter@example.com")) return;

  try {
    await context.archiveEmail(email.messageId);
  } catch (error) {
    console.error("Failed to archive email:", error);
    await context.notify("Failed to archive email", { priority: "low" });
  }
}
```